Someone renamed a settings file on the build machine of a hiking-trail condition reporter, and the job now halts with an error, even though a perfectly good `default` configuration sits in the same folder.

This follows from how the Anthropic SDK treats configuration profiles, the named files that hold authentication settings such as Workload Identity Federation parameters. Profiles enter the credential order twice. In third place, `ANTHROPIC_PROFILE` loads `<config_dir>/configs/<name>.json`. In fifth place comes the active profile, resolved from `<config_dir>/active_config` and falling back to one named `default`.

When `ANTHROPIC_PROFILE` names a profile that is missing, the SDK reports an error instead of trying the next source. The developer either points the variable at the renamed file or unsets it:

```bash
export ANTHROPIC_PROFILE="staging-profile"   # configs/staging-profile.json
```

With the variable unset, the federation environment variables (fourth) are tried before the active profile.